**One-liner to read a scanned document with Claude from my terminal?**

Use `ant messages create`, the `ant` CLI command for the Messages API, and put two content blocks in one user message: a `document` block for the PDF and a `text` block for the instruction.

```bash
ant messages create \
  --model claude-opus-5-6 \
  --max-tokens 1024 \
  --message '{role: user, content: [
    {type: document, source: {type: base64, media_type: application/pdf, data: "@./scan.pdf"}},
    {type: text, text: "Extract the text from this scanned document."}
  ]}'
```

The quoted `"@./scan.pdf"` in `data` is a file reference. The CLI reads the file, detects that it is binary and encodes it as base64, so no separate encoding step is needed. The request goes to `claude-opus-5-6` with `--max-tokens` set to 1024.